A helpdesk developer is designing ticket routing on Claude Sonnet 5. Claude picks a category from a fixed list, and a lookup table maps the category to a team. Her draft list contains both `"Billing Issue"` and `"Billing issue"`, inherited from two older systems, and the lookup matches strings exactly.

She plans to use structured outputs on the Claude API, with the categories as an `enum` in the JSON schema. On Claude Mythos Preview and models with a version number of 5.5 or lower, including Claude Sonnet 5, a returned `enum` value can differ from the schema in capitalization, with no error. Two changes follow.

First, she should compare values case-insensitively, for example by lowercasing both the returned category and the table keys. Second, she should avoid entries that differ only in capitalization. Merging or renaming the two billing entries keeps them from being indistinguishable once case is ignored.